Two typed input entries and a model name are enough for a Python program to request a memory cleanup in Claude Managed Agents. One entry names the existing memory store through `memory_store_id`, and the other lists past sessions through `session_ids`. Steering text in `instructions` may be left out, as it is below. These arguments go to `client.beta.dreams.create()`, which starts a dream, a research preview job on the Claude API.

```python
dream = client.beta.dreams.create(
    inputs=[
        {"type": "memory_store", "memory_store_id": store_id},
        {"type": "sessions", "session_ids": [session_a, session_b]},
    ],
    model="claude-opus-5-6",
)
```